A sales operations analyst has a saved browser routine that checks a rival's pricing page. He launches it by hand on Fridays and forgets roughly one week in three. His company is on an Enterprise plan, where users have the classic side panel of Claude in Chrome until an owner enables the Cowork side panel.

In the classic side panel, he can schedule the shortcut itself. A shortcut is a saved workflow in Claude in Chrome, the browser extension for paid plan users. While creating or editing the shortcut, he toggles on Schedule, chooses the frequency, sets the date and time, and selects which model to use.

Claude runs the workflow at the specified time and notifies him when it is done or needs input. Scheduling suits a workflow that already runs reliably, as his does.